Whether a workspace really separates tenants' custom Agent Skills depends on the cloud that runs Claude. Access to one named workspace can be granted or denied by policy on Claude Platform on AWS. No such per-workspace effect comes from a role on Claude Models on Google Cloud (Anthropic managed): it spans all workspaces of the project, so workspaces sharing a Google Cloud project don't restrict reading, using or managing their resources. The mechanism behind both outcomes is the cloud provider's IAM, through IAM policies on AWS and IAM roles on Google Cloud.